**Q: My Claude chats from Excel on my desktop aren't on my laptop. Where do they live, and how do I wipe them?**

Claude for Excel stores chat history locally in your browser using IndexedDB, and it isn't synced across devices, so the laptop won't show the desktop's chats.

To remove it, clear it from Settings at any time. Reinstalling the add-in or switching between Claude add-ins does not remove it. Clearing deletes only the browser copy; the messages and attached files that Anthropic keeps are not deleted by that action.

If history vanished on a Windows machine where it used to appear, note that some users have been missing chat history after the September and October 2026 Microsoft 365 updates. Anthropic is working with Microsoft on that issue.